Experiments, compounds, sequences, materials and scientific results are the five things a user can interact with in natural language through a Claude.AI assistant connected to the Revvity Signals scientific intelligence platform. The Claude marketplace listing for Revvity Signals AI attributes this ability to the Signals AI MCP Server, which it describes as joining foundation-model reasoning with scientific intelligence from Signals and other systems.